**The `claude-desktop` example profile for IAM Identity Center**

`claude-desktop` is an example named AWS profile for Claude Desktop on 3P with Amazon Bedrock. It uses IAM Identity Center and consists of two blocks in the AWS config file:

```ini
[profile claude-desktop]
sso_session = corp
sso_account_id = 123456789012
sso_role_name = ClaudeDesktopAccess
region = us-west-2

[sso-session corp]
sso_start_url = https://d-xxxxxxxxxx.awsapps.com/start
sso_region = us-east-1
sso_registration_scopes = sso:account:access
```

The profile block names the session, the account ID, the role and the region. The `corp` session block holds the start URL, the SSO region and the registration scopes.